Ahead of a model upgrade, the developer of a chess coaching service audits a habit in the code: it rewrites a tool's entry in `tools[]` as a student's lesson advances, then replays the full history, thinking blocks included. The question is which target models will reject that.

Editing the entry invalidates earlier thinking blocks. Sending them back returns a 400 on every account for Claude Opus 5.6, Claude Sonnet 5.6, Claude Fable 5.2 and Claude Mythos 5.2. Choosing a model outside that list gives no guarantee, because other models that run the same check may return the 400 as well. The edit also restarts the prompt cache.

Before upgrading, the service should stop editing `tools[]`. It can replace a definition with a `tool_addition` block carrying a `tool_definition` under beta `inline-tools-2026-09-15`, where the platform offers it, or save new tool text for a new conversation.